**Q: Anthropic's Zero Trust guide lists human approval under its top tier. Does that mean smaller deployments can ignore it?**

No. Human-in-the-loop approval for high-risk actions is indeed the Advanced tier of output filtering in Anthropic's "Zero Trust for AI agents" guide, above Foundation and Enterprise. However, the guide also says: "Human-in-the-loop review is valuable at any tier and absolutely necessary for high-risk actions." A deployment at a lower tier still needs a person's review when its agent takes high-risk actions. The Advanced implementation has three requirements: require human review before executing actions with significant consequences, present clear descriptions of the intended actions, and log approval decisions for audit.